**Q: Where should I generate the certs for a self-hosted Agent Proxy pod? I've never done this part.**

Generate them on a machine you trust. Claude Code's self-hosted Agent Proxy (public beta) needs its certificate authorities (CAs) and a listener certificate, and for a Kubernetes pod you make them the way the proxy's VM setup steps describe, with its CA script.

Run the CA script as yourself, and set two of its variables:

* `DEST`: a new folder in your home directory
* `OWNER`: your own account

The private keys then go into Kubernetes Secrets. Once they are stored in their Secret, delete the local copies of those private keys from your machine.